A site reliability engineer at a news publisher keeps six terminal tabs open. In one she signs in to update some member roles in her Claude organization, assuming the extra power stays inside that tab.

Part of it doesn't. Signing in for the Admin API with the `ant` CLI looks like this:

```bash
ant auth login --profile admin --admin
```

A usual `ant` sign-in works in one workspace, while this admin sign-in can make changes across the organization. The command also makes `admin` the CLI's active profile, and her other shells use that profile too. Until she switches back, clients in those tabs that use the active profile, such as the `ant` CLI, can run as an admin.

She should run `ant profile list` before signing in and note the profile marked with an asterisk. Afterwards she returns to it, for example with `ant profile activate default` if it was `default`.